Before each live demo, Mateo edits his `settings.json`, runs Claude Code, and then tries to remember which lines to change back. The Claude Code CLI flag `--settings` removes the editing step. It accepts either a path to a settings JSON file or an inline JSON string:

```bash
claude --settings ./settings.json
```

Values passed this way override the same keys in his `settings.json` files for that session. Any key he leaves out keeps its file-based value, so the demo file only needs the few keys that differ.

Two details can surprise him. Most lists merge with the lists in his settings files instead of replacing them, so a shorter list in the demo file usually doesn't remove existing entries. Also, a path must point to a regular file no larger than 2 MiB.